**An older tunnel may need other reading before a second install**

Planning to serve an existing MCP tunnel from more than one cluster or host in Claude Enterprise starts with a look at its page in claude.ai. Check whether **Connect tokens** is absent, or whether the page displays a **Beta token** or a **Beta** badge. Any one of these is enough to mark a research preview tunnel. In that case the guidance to go through before anything else is titled "Upgrading from research preview".